What a science lesson says and which page holds each piece are settled by a content mapping that has no say over layout. In Anthropic's `k12-lesson-plan-creation` skill (GitHub repository anthropics/k12-teacher-skills), Claude applies this mapping when it gets to Step 5 (Output) in SKILL.md. Whichever path the lesson took, step 5a writes the mapped science content into the material-source JSON file, which is named `lesson.json`.